An investor relations associate at a mid-sized manufacturer spends her mornings moving between a calendar of corporate events, a filings database and the publication pages of several competitors. She wants to know whether Claude can reach that kind of financial information from one place.

The Claude marketplace lists a plugin called Aiera that is built for this. Its listing describes it as "Access to Aiera's financial data APIs, including live events, filings, company publications, and much more." An API is an interface through which one program requests data from another, so the plugin is the link to Aiera's data services. The three kinds of material she follows, namely live events, filings and company publications, are the three that the description names. She can find the listing at claude.com/marketplace/plugins/aiera, where the plugin's tools are named one by one.